### `mcpTools`, `agents` and `memoryFiles` (TypeScript Agent SDK)

`mcpTools`, `agents` and `memoryFiles` are arrays in the TypeScript Agent SDK's `getContextUsage()` response that attribute context tokens to individual items. `mcpTools` covers single MCP tools, with `name`, `serverName`, `tokens` and an optional `isLoaded`. `agents` covers subagents, with `agentType`, `source` and `tokens`. `memoryFiles` lists each loaded memory file with its `path`, `type` and cost in `tokens`.

```typescript
// q is the Query object that query() returned
const usage = await q.getContextUsage();
for (const tool of usage.mcpTools) {
  console.log(tool.serverName, tool.name, tool.tokens);
}
```